A property management firm's developer needs to change one Claude setting on a maintenance channel, drop another so it falls back to the wider default, and leave the rest alone. He also wonders what happens if one of his values is rejected.

The Claude Tag Update Slack Channel endpoint, in beta, handles this:

```
POST /v1/organizations/claude_tag/slack_channels/{id}
```

The update is partial. A setting he leaves out of the request is unchanged, and a setting he sends as null is cleared, which makes the channel inherit it. The request is all or nothing: should any value be refused, none of the settings in that request are stored, so he never ends up with half his changes applied. One kind of conversation is excluded entirely. A group direct message takes no settings, and updating one returns 400.